# How to build the workbook with datapack-builder

These steps follow the workbook-building phase of datapack-builder, a skill in the investment-banking plugin of Anthropic's financial-services repository on GitHub. The skill directs Claude to assemble extracted financial data into a standardized Excel file called a data pack.

1. **Read the xlsx skill's documentation first.** All Excel file manipulation goes through the xlsx skill, an instruction that datapack-builder marks as critical.

2. **Create the tabs.** They are Executive Summary, Historical Financials, Balance Sheet, Cash Flow, Operating Metrics, Property Performance (if applicable), Market Analysis and Investment Highlights.

3. **Format the cells.** Headers are bold, left-aligned and 11pt. Financial data in millions takes `$#,##0.0`, operational data takes `#,##0` without a dollar sign, and percentages take `0.0%`. Years are text so that no comma is inserted. Negatives use accounting format with parentheses. A single underline goes above subtotals and a double underline below totals.

4. **Insert formulas.** Every subtotal and total is a formula, and calculated values are not hardcoded. Link the balance sheet to the income statement where appropriate, link the cash flow to both of those statements, and add cross-tab references for validation.

5. **Keep relative row offsets out of the generating code.** A line such as the following is the skill's example of what not to write:

```python
formula = f"=B{row-15}/B{row-19}"
```

Offsets and magic numbers break silently when rows are added or removed, cannot be verified by reading the code, and make the delivered file very hard to debug.

6. **Finish the presentation.** Freeze the top row and first column on each data tab, set column widths of typically 12-15 characters, right-align numbers, left-align text and headers, and keep the appearance clean and minimal.